Sessions, which you start for an agent in an environment, aren't resources in the Anthropic Terraform provider, so a configuration has no resource block for declaring one. When sessions need to start on a schedule, use a scheduled deployment instead. Otherwise, the configuration can output the values that a session needs, for use with the SDK's method for creating a session.